The head of a corporate patent department has heard that AI speeds things up, but speed is not her main concern. She wants to know whether the drafts get any better and whether misunderstandings go down.

Customers of Solve Intelligence, the patent AI built on Claude, reported quality gains alongside their efficiency gains, according to Anthropic's case study. Drafting becomes a conversation with the assistant, and customers named three improvements: better translations, fewer miscommunications, and often stronger drafts. The reason given is that the assistant works from a much richer body of context. These are customer reports, and the case study says drafts are "often" stronger rather than always, a qualification she should keep when she briefs her team.